**Should I send a dummy "please continue" message after `pause_turn`? I'm on the Ruby SDK with a message thread.**

A filler message isn't needed. The SDK thread helper for message threads, a beta feature of the Claude Messages API (header `message-threads-2026-08-12`), resumes a `pause_turn` response when you call its send method and pass no messages at all. In Ruby, that method is `send_message()`:

```ruby
thread.send_message()
```

The name differs by language. Go and C# spell it `Send()`, and the other SDKs, such as Python and TypeScript, use `send()`. Whichever one you're using, the empty call is what tells the helper to pick the paused turn back up.